A furniture-catalog vendor keeps an `elst_` ID hard-coded in a config file. One morning, fetching Anthropic's CSV with that ID from the Claude API returns a 404 error.

The CSV is a version of the zero data retention (ZDR) eligibility list. When its download returns 404, the remedy is to find the newest version again and use that version's ID. In the Python SDK, that means calling `client.beta.user_profiles.eligibility_lists.list(policy="efs_edc_20261119", limit=1)` and passing the returned `id` to `client.beta.user_profiles.eligibility_lists.download(...)`.

Two other errors mean the same thing on both beta requests, listing and downloading:

- **403:** the credential lacks the role that these requests need, which is developer or higher.
- **503:** try again.

Both requests work only on the Claude API.